An operations engineer named Kofi runs a nightly inventory of a large memory store on Amazon Bedrock. The job makes many small requests because each response brings only 20 items, and he wants fewer round trips.

List Memories, part of the Claude API beta for Amazon Bedrock, has an optional `limit` query parameter that sets the most items a page may hold. It accepts 1 to 100 and defaults to 20.

```
GET /anthropic/v1/memory_stores/{memory_store_id}/memories?limit=100
```

Two details shape what Kofi will see. If he adds `view=full` to include each memory's content, a page holds no more than 20 items, whatever `limit` says. And both kinds of item count toward the limit: `memory` objects and the `memory_prefix` markers that group deeper memories when `depth` is `1`.